Teachers, students, and teams who want to gather content in one place, arrange it, and share it can do so on a collaborative visual board. The boards known as padlets serve those three purposes: collecting, organizing, and sharing. They belong to Padlet, the visual board platform, which has a connector listed in the Claude marketplace.